**A refused value versus a check that never ran**

Anthropic may turn down the region, project number, or name of a customer-owned Google Cloud Storage bucket, or it may be unable to run its check at all. In the Enterprise Frontier Safeguards beta, the first calls for following the error's `message`. The second calls for another try a few minutes later, then your Anthropic account team if nothing changes, and it can also happen when attaching the bucket to a workspace. The Admin API activate request reports them as a 400 and a 503 respectively, neither with an `error.details.error_code`.